While testing, a freelance data journalist installs her Claude Code plugin straight from a folder on her disk. One skill is missing. Its folder was a symbolic link pointing to a neighbouring plugin in the same marketplace, the catalog that lists both plugins.

Her install method explains the gap. When a plugin comes from a local path, or from a `command` source whose `mode` is left at the default `copy`, Claude Code preserves only those symlinks that resolve within the plugin's own directory. Every other link is skipped, and that includes links to sibling plugins. The usual handling, in which Claude Code copies in the content of a target found elsewhere in the marketplace, does not apply to these two kinds of install. For them, anything the plugin needs has to resolve inside the plugin's own directory.